**List External Storage on Claude Platform on AWS**

On Claude Platform on AWS, the beta List External Storage endpoint (`GET /v1/organizations/external_storage`) is reached at the regional host `aws-external-anthropic.$AWS_REGION.api.aws`. The request is signed with AWS SigV4 rather than authenticated with a Bearer API key. Besides the version and beta headers, the example call passes `x-amz-security-token` with the AWS session token and `anthropic-workspace-id` with the workspace ID.

```bash
curl https://aws-external-anthropic.$AWS_REGION.api.aws/v1/organizations/external_storage \
    -H 'anthropic-version: 2026-10-21' \
    -H 'anthropic-beta: efs-2026-10-01' \
    --aws-sigv4 "aws:amz:$AWS_REGION:aws-external-anthropic" \
    --user "$AWS_ACCESS_KEY_ID:$AWS_SECRET_ACCESS_KEY" \
    -H "x-amz-security-token: $AWS_SESSION_TOKEN" \
    -H "anthropic-workspace-id: $ANTHROPIC_AWS_WORKSPACE_ID"
```